**My manager wants a date for our Enterprise Frontier Safeguards decision. Where do I find one, and can we start the real work after approval?**

Look at the application's page in the Verification Portal. It shows when to expect a decision, along with anything you need to answer or try again. Review for Enterprise Frontier Safeguards (EFS, in beta) can take several weeks.

Waiting for approval before starting could cost you time. If your company plans to accept the EFS terms, begin preparing for the program requirements now, since meeting them can take a while. Approval only makes the company eligible; EFS isn't on until you accept the terms and set up a workspace.